**Plugins setting in Claude for Government**

**Plugins** is a setting under Integrations on the **Config** page of the Claude for Government admin portal. Tenant administrators and organization owners use it to upload plugin packages and deliver them to members. It applies to Claude Desktop. The default is none, so members receive no plugins through this setting until an administrator uploads a package.